Reviewing a teammate's pull request, Oren notices that the Ruby chatbot closes its connection to the server on the last line of the script, a line that never runs if an error occurs earlier. The Ruby version of the Model Context Protocol (MCP) "Build an MCP client" tutorial gives the fix. A client should always close the transport when done, use `begin`...`ensure` for proper cleanup, and handle server disconnections. The transport is the client's link to the MCP server, which is `MCP::Client::Stdio` in this client. Its `cleanup` method calls `@transport&.close`, and the entry point, shortened here, invokes it from `ensure`:

```ruby
begin
  client.connect_to_server(ARGV[0])
  client.chat_loop
rescue => e
  puts "Error: #{e.message}"
  exit 1
ensure
  client.cleanup
end
```

With this layout the transport is closed after a normal exit and after a failure.